**`session.error` in Bedrock sessions with S3 resources**

`session.error` is the event that reports problems in a Managed Agents session (beta) on Amazon Bedrock that has an `s3_mount` or `s3_object` resource. It reports a failed mount, a failed copy, or a `working_directory` that cannot be created. Those are not the only possibilities, because the event can report other causes as well. In such a session, a Send Events request still succeeds when the sandbox does not start.